Some output from a Claude support chatbot is held to a perfect score. When a customer is told introductory facts about the company or its products, every statement should match what Claude had in its context; this is tracked as response accuracy, with a goal of 100 percent. An insurance quote is vital to a successful customer interaction, so Claude should recognize when one is called for and get it right, again with a 100 percent goal. The metric covering that timing and quality of generated informational content is content generation effectiveness.